`ThreadingHTTPServer` from Python's `http.server` module can run a minimal AI security server for Inference hooks (Claude Enterprise only), the service Anthropic calls for allow or deny verdicts:

```python
from http.server import BaseHTTPRequestHandler, ThreadingHTTPServer


class VerdictHandler(BaseHTTPRequestHandler):
    protocol_version = "HTTP/1.1"

    def do_POST(self):
        self.rfile.read(int(self.headers.get("Content-Length", 0)))
        verdict = b'{"action": "allow"}'
        self.send_response(200)
        self.send_header("Content-Type", "application/json")
        self.send_header("Content-Length", str(len(verdict)))
        self.end_headers()
        self.wfile.write(verdict)


ThreadingHTTPServer(("", 8000), VerdictHandler).serve_forever()
```

The handler allows everything and verifies no signatures, so add verification before enforcing. It needs a public `https://` URL, which a TLS-terminating reverse proxy on a host you control can provide. A reverse-tunnel service can't fill that role.